**Keeping a bearer token off the curl command line**

Reviewing a colleague's pipeline, Hassan notices that the Owner's token is typed into curl's arguments, where it can show up in the process list and the build log.

For the Claude Code self-hosted environment endpoints (public beta on Team and Enterprise plans), the fix is to feed the authorization header through stdin with `-H @-`. `$ADMIN_TOKEN` is the claude.ai OAuth access token of an account with an Owner role:

```bash
curl -fsS -X DELETE -H @- \
  -H "anthropic-beta: ccr-byoc-2025-07-29" -H "anthropic-version: 2023-06-01" \
  "https://api.anthropic.com/v1/code/runners/self-hosted/pools/$ENVIRONMENT_ID" \
  <<<"Authorization: Bearer $ADMIN_TOKEN"
```

Written this way, the token stays out of curl's argument list, the process list and the log. Hassan also needs to check the curl version on the build host, because `-H @-` requires curl 7.55 or later. An older curl treats `@-` as a literal header and sends the request without authorization.